**Q: Experienced eval person here. I avoid using a judge from the same model family as anything I'm testing. Is that still considered the right instinct?**

Yes. Anthropic's eval-audit-and-sweep skill, in the cwc-workshops repository, lists this as self-preference in its audit checklist: LLM judges tend to prefer outputs that resemble what they would have written themselves. The check it gives Claude is whether the judge model comes from the same family as any model under test. Two mitigations are named. You can use a judge from a different provider, or you can use a jury of judges drawn from different families and take a majority vote. The checklist describes these as mitigating the bias.